**Which fields should my UI display for a message that another agent sent?**

I've got peer messages coming through the TypeScript Agent SDK stream, but some have no `body`. Do I skip those?

Don't skip them. For a peer message (one from a teammate, a subagent or another Claude Code session), display two fields of the `peer` origin: `name`, the sender's display name, and `body`, the text between the `<cross-session-message>` or `<agent-message>` tags. Both require Claude Code v2.1.205 or later. The `body` field can be absent, and in that case you render the message text from `message.content` as plain text, keeping its tags and any notes.

One version exception applies: before Claude Code v2.1.299, use that plain-text rendering for every peer message, because `body` holds only the first message of a merged turn.